For any one host, `mcp.allowed_hostnames` accepts either a bare hostname or a set of `host:port` entries. A self-hosted Claude Managed Agents server treats the bare form as permission to connect to that MCP host on every port. The other form takes one entry for each port you want. Combining the forms for the same host keeps the server from starting. A hostname on this list can also go in `mcp.private_hostnames`, which lets it resolve to a private address and can be set only in the settings file.